**Finding the right entry when connecting Google to Claude Tag**

An IT generalist at a veterinary clinic group is asked to get Claude reading the shift calendar in staff channels. A colleague hands him a JSON key file from Google Cloud Console, while a manager says that a simple login should do. He wants to know where each option goes.

Claude Tag's **Add a connector** dialog supports both:

| Route | Entry to select |
| :- | :- |
| Google sign-in | **Google Drive**, **Google Calendar** or **Gmail** |
| GCP service-account key | **Custom connector** |

The manager's login idea corresponds to the **Google Calendar** entry. The key file belongs under **Custom connector**. Whichever route he takes, Claude Tag creates two things: a credential, and an allowed-websites rule for the Google hosts that the connector uses.